Shared team workspaces are coming to a note-taking app that has served only individuals so far. Questions about invitations and seat counts will need their own intent categories in the app's Claude API ticket router. The product manager asks the developer how soon the new categories can be trusted.

Adaptation speed is the success criterion for this moment. It measures how quickly Claude can adapt to new categories or to changing ticket patterns. The test is to introduce the new ticket types and measure how long the router takes to reach satisfactory accuracy on those categories specifically. More than 90 percent is one example of a satisfactory level. The suggested goal for Claude ticket routing is to get there within 50–100 sample tickets, so the developer can report progress as accuracy on workspace tickets against the number of samples used.